A board-game rules assistant loads a base rulebook, three expansion booklets and an errata sheet into each Claude API request, well past 20k tokens. The player's question sits on line one. The developer is looking for a cheap way to get better rulings from Claude Opus 5.6.

Moving the question to the end of the prompt, after all the documents, is such a change. For long-context prompts to current Claude models, queries at the end can improve response quality by up to 30 percent in tests, especially with complex, multidocument inputs like this stack of booklets. The 30 percent figure is an upper bound from testing, so a given app may gain less.

```text
{{RULEBOOK}}
{{EXPANSION_BOOKLETS}}
{{ERRATA}}

Can a player trade cards during another player's turn?
```